# Worked Example: Three Agents Introduce Themselves

Of the two patterns behind the Claude Opus 4.8 system card's multi-agent results, the fixed N-agent team with hub-based peer messaging is the one traced here; the other is dynamically spawned async subagents. Both appear in the Claude Cookbook recipe "Async multi-agent orchestration," published June 8, 2026.

**Environment.** Install the public Anthropic Python SDK with `pip install -qU anthropic` and put any API key in `ANTHROPIC_API_KEY`. `anthropic.AsyncAnthropic()` reads that variable. The recipe sets `MODEL = "claude-opus-4-8"` and expects you to replace it with the newest Claude model you have. Concurrency comes from `asyncio`, and a run typically takes under thirty seconds.

**Cast.** The team is one lead and two helpers, each with a one-line persona: `helper1` is a backend engineer named Ada, and `helper2` is a designer named Bo. They have no domain tool. The lead's system prompt is built like this:

```python
TEAM_SYSTEM = "You are {name}, one of 3 agents working together (peers: {peers})."
system = TEAM_SYSTEM.format(name="lead", peers=["helper1", "helper2"])
```

**Sample run with `claude-opus-4-8`.**

1. `helper1` called `send_message` to `lead` and `helper2`.
2. `helper2` sent its own introduction, and Ada's message arrived with the result of that call.
3. `lead` sent its introduction and received both helpers' messages the same way.
4. `helper1` called `wait_for_message({})` and got `woke: new messages`.

Steps 2 and 3 show messages reaching agents without any wait, appended to the result of another tool call. Step 4 shows the intended use of `wait_for_message`, which has no inputs and blocks until a peer writes: Ada had finished her introduction and had nothing left to do.

The lead's task closes the example. Once everyone has introduced themselves, it writes a one-sentence summary of the team and ends the run.